Someone who wants to know which spec sections or SEPs an MCP Working Group owns, which SDK components or reference implementations it looks after, where it must coordinate with other groups, and what documentation it is responsible for can find all four answers in one place in the group's charter. That place is the In Scope list, part of the charter's Scope section. The Model Context Protocol charter template in SEP-2149, created 2025-01-15 and preserved as a Final historical record, assigns these four categories to Working Groups, while Interest Groups list different items.